# Two ways to drag in the browser toolset of the Claude API

The browser toolset in the Claude API's beta Messages endpoint describes a drag with the left mouse button in two ways: as one action, or as a pair of actions. Both work with coordinate targets. A coordinate target (`BetaBrowserCoordinateTarget`) is a point in the browser viewport, in viewport pixels.

| | One action | Pair of actions |
|---|---|---|
| Action names | `left_click_drag` | `left_mouse_down`, then `left_mouse_up` |
| Input types | `BetaBrowserLeftClickDragInput` | `BetaBrowserLeftMouseDownInput`, `BetaBrowserLeftMouseUpInput` |
| Config override objects | `BetaBrowserLeftClickDragConfig` | `BetaBrowserLeftMouseDownConfig`, `BetaBrowserLeftMouseUpConfig` |

**The single action.** `left_click_drag` carries the whole gesture in one input. It presses at `from`, drags to `target` and releases. Element references are not accepted at either end, because `from` and `target` must both be coordinate targets.

**The pair.** `left_mouse_down` handles only the start of the gesture. It presses the left mouse button at a viewport coordinate, given in its `target` field as a `BetaBrowserCoordinateTarget`, and holds it down. `left_mouse_up` handles the end by releasing the left button at a viewport coordinate. Pairing the two performs a custom drag.

The word `target` therefore plays a different role in each approach. In `left_click_drag` it is the point that the drag goes to, while the press happens at `from`. In `left_mouse_down` it is the point where the button is pressed.

Config overrides are defined per action. The single-action drag has one such object, and the press and the release of the custom drag each have their own.